**In a multiagent session on Claude Managed Agents, how can I tell which agent configuration a given subagent thread ran with, and which thread is its parent? I have the thread ID.**

Retrieve the thread with the GetThread operation, `GET /v1/sessions/{session_id}/threads/{thread_id}`. A session thread is the event stream of one subagent, and the retrieved object carries an `agent` snapshot and a `parent_thread_id`, which cover your two questions. It also carries `status`, `stats` and `usage`.

The path needs both IDs, the session's and the thread's. Python and TypeScript expose the call as `client.beta.sessions.threads.retrieve`, while Go names it `client.Beta.Sessions.Threads.Get`. Managed Agents is in beta, so direct HTTP calls need the header `anthropic-beta: managed-agents-2026-04-01`, which the SDK sets for you on session methods.